**Applying the same edit to many recordings**

When a whole series needs vertical versions, or each episode in a folder needs the same cleanup, a single edit can be repeated over the full set. The first recording serves as a test, after which the remaining recordings are processed and links are reported. This is how the Claude marketplace describes `batch-edit-recordings`, one of the components of the Descript video and podcast editing plugin.